# The Stop Event in Claude Code

Claude Code hooks are user-defined handlers, such as shell commands or LLM prompts, that run automatically at set points in a session. The `Stop` event marks the moment when the main Claude Code agent has finished responding. Two other endings are handled separately: a turn cut short by an interrupt fires `Interrupt` (Claude Code v2.1.335 or later), and a turn ended by an API error fires `StopFailure`. `Stop` runs in neither case.

A Stop handler receives JSON with `hook_event_name` set to `"Stop"`. On top of the common input fields that all hooks get, it carries four fields of its own: `stop_hook_active`, `last_assistant_message`, `background_tasks`, and `session_crons`.

The `last_assistant_message` field holds the text content of Claude's final response. A hook that acts on the turn that just ended, such as one that reads the answer aloud or sends a notification, should take the text from this field. Opening the file at `transcript_path` is less dependable, because the transcript isn't guaranteed to include the final message at Stop time on all versions.

The two arrays answer a different question: whether the session is done, or only paused until background work wakes it back up. `background_tasks` lists in-flight tasks and `session_crons` lists scheduled wakeups. Both are present when the task registry is reachable, and each is empty when nothing is in flight or scheduled.

Not every use of this event needs hook configuration. The built-in `/goal` command is a shortcut for a prompt-based Stop hook scoped to the current session, and it suits the case where you want Claude to keep working toward a condition.